An `invalid_request_error` while counting tokens on the Claude API does not always mean that the Messages API would refuse the same request. One cause is the MCP connector: a developer can use it when creating a message, but a request containing it cannot be measured ahead of time, because the token counting endpoint, `messages/count_tokens`, rejects it.